"Read the README for that project and tell me how to install it" identifies an exact document but contains no address. For a model such as `claude-opus-5-6` to open that document through the Claude API, it first has to find where the document lives, and then it has to retrieve the content. Two tools cover those steps: web search locates the named resource, and web fetch (`web_fetch`) retrieves it. The same pairing handles a named article, pricing page or documentation section, provided that web search is turned on alongside web fetch.